You can strip the bundled skills and bundled workflows out of Claude Code without losing the skills you added yourself. Anything in `.claude/skills/` or `.claude/commands/`, and any skill supplied by an installed plugin, is unaffected by the removal. Two equivalent controls perform it: the `disableBundledSkills` setting, and the environment variable `CLAUDE_CODE_DISABLE_BUNDLED_SKILLS` with the value `1`.